A trend that points one way in aggregated data and reverses once the data is segmented is called Simpson's paradox. Explaining past events with information from the future is called look-ahead bias. When outliers have a disproportionate effect on an average, the question to ask is whether a median should replace it. All three points appear among the statistical traps that the `/validate-data` skill in Anthropic's Data Analyst plugin checks an analysis for.